**An RS256 token arrives for someone who logged in under ES256**

A long-time user's original ID token was signed with ES256, yet the app's latest refresh for that user returns one signed with RS256. In signing in with Claude (beta), this is expected after the app's switch to RS256 takes effect. The date of the person's sign-in doesn't decide how a refreshed ID token is signed. The app's current signing algorithm setting does.